A developer's "decided by" column crashes on some rows, because her code assumes that a person's name is always present.

On a Connector Request, returned by Approve Connector Request in the Claude Admin API, `resolved_by` names who made the decision that `status` reports, and it has three possible forms. An `api_actor` is an Admin API key, identified by `api_key_id` (prefixed `apikey_`) and named even after the key is deleted. A `user_actor` is an owner in claude.ai, with `user_id`, `name` and `email_address`; the last two can be null. The whole field is null while the request is `pending`, when the deciding owner has left the organization or deleted their account, or when Anthropic enabled the connector.

She checks for null first, then branches on `type`. The Connectors API is a Claude Enterprise beta, unavailable to Claude Platform (Claude Console) organizations or those with HIPAA readiness enabled.